## How to move a hand-added Gmail MCP entry to a claude.ai connector in Claude Code

Suppose you added an MCP server named `gmail` whose URL points at `gmail.mcp.claude.com`, then tried to sign in with `claude mcp login` or through the `/mcp` panel. Claude Code answers that `"gmail" is Anthropic-hosted and doesn't support local OAuth`. That host, like `gcal.mcp.claude.com` and `microsoft365.mcp.claude.com`, is an Anthropic-hosted connector host that authenticates through a third-party identity provider, so the service has to be connected on claude.ai.

**Step 1: delete your own entry.** Left in place, it can hide the claude.ai connector at the same URL.

```bash
claude mcp remove gmail
```

**Step 2: verify the removal if Claude Code is unsure.** For a `user` or `local` scope entry, the command may say the server `may not have been removed`, ending with `then remove the server again if it is still listed`. This happens when `~/.claude.json` couldn't be read back. Even when the reason given is `the file was not found`, the entry may remain. Run `claude mcp get gmail`, from the owning project directory if the scope is `local`, and repeat the remove if the server still shows up.

**Step 3: connect the service.** Open claude.ai/customize/connectors (Settings → Connectors on claude.ai) while signed in to the account that you use in Claude Code, and connect Gmail there.

**Step 4: check your login method.** The connector shows up in Claude Code automatically if your active authentication method is a claude.ai subscription login. The error text points to `claude auth login` for that requirement.